Claude in Chrome needs supporting permissions in addition to those for browser control. `sidePanel` lets Claude appear beside the page, and `storage` saves your preferences. `alarms` runs scheduled tasks at times you choose. `notifications` alerts you when a task finishes or needs your action, and `offscreen` plays notification sounds in the background. `downloads` lets Claude download files from websites and open them when asked. `declarativeNetRequestWithHostAccess` identifies the extension to Anthropic's servers for understanding usage and troubleshooting. `nativeMessaging` will allow integration with Claude Desktop or Claude Code on your computer once Anthropic enables that capability.